Comparing a new regulation with a company's position requires knowing what the company has publicly promised, which rules already apply to it, and what it actually does in operation. Those three answers sit in one configuration file, `~/.claude/plugins/config/claude-for-legal/privacy-legal/CLAUDE.md`, under `## Privacy policy commitments`, `## Regulatory footprint` and the systems list of `## DSAR process` respectively. Practices recorded in privacy impact assessments (PIAs) feed the comparison too. Claude is instructed to read this baseline by reg-gap-analysis, a privacy-legal plugin skill in Anthropic's claude-for-legal repository.